Underwriters at the health insurer Curative used to scrub spreadsheets by hand to get at employee data. An agent now extracts that data for them, which speeds up their work. The same agent follows up with brokers on every quote, since brokers are the main route through which it helps sell Curative's plan to employers. This agent, built on Claude Opus, is named Brad.